**Q: I've got an Admin API key, so I should be able to change every `inference_data_privacy` setting on a workspace, right?**

An Admin API key is actually the more limited credential here. To set `inference_data_privacy` with the Claude API's Update Workspace endpoint (`POST /v1/organizations/workspaces/{workspace_id}`, beta organization API), use an OAuth token or an API key that belongs to a user or a service account.

With an Admin API key, a single change is possible: setting `safeguards_storage`, the destination for data that Anthropic's safeguards systems retain, to `none`. Even that is allowed only if the organization is on zero data retention and the change doesn't detach storage. Changes to `human_review` or `transcripts_storage` need one of the other credentials. Whichever you use, the request also requires the `anthropic-beta` value `efs-2026-10-01`.